A theatre's stage manager uses an assistant to draft lighting cue sheets. Between seasons the developer runs a reset script that blanks every text setting, intending to refill them once the new director sends notes.

That script needs adjusting for Claude Managed Agents, where the assistant is an agent, a stored configuration updated through `POST /v1/agents/{id}`. Four of its fields are scalars, meaning single values: `model`, `system`, `name` and `description`. Supplying any of them replaces what was stored. Clearing is more restricted: `null` works for `system` and `description`, while `model` and `name` can only be swapped for another value.

A workable reset empties two fields, gives the agent a placeholder name, and omits `model` so the stored one is preserved:

```json
{"system": null, "description": null, "name": "Cue Sheets (off-season)"}
```